A chess server team is rewriting its Python operations scripts in Rust, including one that connects the team's Amazon S3 bucket to Claude. The old version searched the error message for a code, and a line-by-line port won't work.

Two things change in the Anthropic Rust SDK for customer-owned storage requests under Enterprise Frontier Safeguards (EFS, in beta). First, the Admin API methods have to be switched on:

```bash
cargo add anthropic --features admin
```

Second, the text of a Rust error doesn't include the response body, so searching it for `error.details.error_code` is the wrong approach. The port calls `error_code()` on the API error to get the code. Authentication carries over unchanged: an access token with the `org:admin` scope in `ANTHROPIC_AUTH_TOKEN`, from an account with the admin role, and `ANTHROPIC_API_KEY` unset.